Three approaches to one problem, tried within the same amount of time: that is the benefit one Brex engineering lead reported from agentic coding in October 2025. By his account, the third attempt leaves him with a much clearer understanding and a much cleaner interface. He does not believe he saves time; the gain, as he sees it, is that he refines the problem itself much more. The engineer is Hércules Gimenes of Brex's Product AI team, and the tool is Anthropic's Claude Code.